After her company moved Claude Desktop from a cloud provider to Claude Enterprise, Lena, a technical writer, got her uploaded plugins back, but the skill she wrote for formatting release notes is missing. She looked in **Settings > Privacy > Import** and it isn't offered there. Her admin says the toggle for **Skill and plugin security scanning** is locked off.

This is expected behavior. When that setting is locked off for a reason other than HIPAA, for example zero data retention or customer-managed encryption keys, skills don't migrate, while plugins and plugin marketplaces still do. The import screen doesn't list the skills either. Lena's route is to upload the skill herself in **Customize > Skills**, and admins of such organizations should tell users to do this. A HIPAA-ready organization is a different case, since it migrates no plugins or marketplaces either.